**Planning a long research run with the Go tool runner**

A research assistant written in Go gathers material over many turns and then writes a report. It uses the beta tool runner from Anthropic's Go SDK, which manages the request-and-tool loop against the Claude API. This plan separates what the runner does unprompted from what the program has to request.

*Automatic behavior*

- When a response stops with `pause_turn`, the runner picks the conversation up again. No code is needed.
- When `max_tokens` truncates a tool call, the runner declines to execute it.

*Requested behavior*

- **Shrinking the history.** After the gathering phase, the program calls `CompactBeforeNextTurn(anthropic.BetaCompactionConfigUnionParam{})`, which puts a summary in place of the history. This depends on `anthropic.AnthropicBetaCompact2026_09_04` being in `Betas`.
- **Swapping tools.** For the writing phase, `RemoveTools(tool)` drops the lookup tool and `AddTools(tool)` brings in one that saves drafts. Both depend on `anthropic.AnthropicBetaInlineTools2026_09_15` being in `Betas`.
- **Editing the next request.** The runner's public `Params` field lets the program adjust the upcoming request while stepping through the run.

The assistant uses compaction and tool changes, so its `Betas` lists both constants. A simpler version that kept one tool set throughout and only summarized would list just the compaction entry. To notice the switch between phases, the program steps with `NextMessage()` and reads each message.